**Two routes to the same setting**

A developer at an online learning company keeps the tutoring app's Claude Platform workspace on Anthropic-managed storage. She is choosing between bringing the company's own encryption key and having colleagues handle flagged cases in place of Anthropic's reviewers. A teammate says only the key option leads to Access Transparency, so she is inclined to pick it for that reason alone.

The teammate is mistaken. Both choices belong to Enterprise Data Controls, which on Claude Platform lets an organization use a customer-managed key or turn off Anthropic Human Review on Anthropic-managed storage. Either one can turn on Access Transparency, so she doesn't need to pick the key to get there. Her organization gets Enterprise Data Controls by accepting the EFS and Enterprise Data Controls terms, where EFS stands for the beta Enterprise Frontier Safeguards.